To message one person privately in a Zoom Video SDK for Web session, an app needs that person's user ID. The list of users available as recipients, with `displayName` and `userId` for each, comes from `chatClient.getReceivers()`. The text and the ID are then passed to `chatClient.send(text, userId)`. Reaching every participant needs no ID and uses `chatClient.sendToAll(text)` instead. Both sending calls are awaited.

```javascript
const chatClient = client.getChatClient();
const receivers = chatClient.getReceivers();
receivers.forEach(user => {
  console.log(user.displayName, user.userId);
});
await chatClient.send('Hello!', 12345);
```